**Allow-all egress in Claude Tag**

Allow-all egress is a `*` domain entry with its ports listed. In Claude Tag, Claude's Slack product for Team and Enterprise plans, a domain entry sits in an access bundle and lets a host through the network boundary with no credential attached. The `*` entry extends that to any host, on the listed ports and for the methods the entry allows. A domain entry permits only read requests until you change its methods.